"Friendly but factual, not too long" is how a public aquarium's developer described the tank labels she wants from Claude. She has added adjectives three times, and the labels still come back either chatty or encyclopedic.

When output quality depends on seeing examples, an Agent Skill should show them. A Skill is a set of instructions in `SKILL.md` that Claude reads when relevant, and its examples pattern consists of input/output pairs, just as in regular prompting. Examples convey the desired style and level of detail to Claude more clearly than descriptions alone.

```markdown
Write tank labels following these examples:

**Example 1:**
Input: seahorse tank, shallow, lots of seagrass, look for curled tails
Output: Look closely at the seagrass. Can you spot a curled tail holding on?
```

She adds further pairs from labels that the staff already like, each matching a keeper's rough note to the finished wording.